Usage credits for paid Claude plans (Pro, Max, and Ultra) generally expire 12 months after the purchase date if they were bought on or after December 7, 2026. The rule covers one-time purchases, usage bundles, and auto-reload purchases alike. When credits expire, whatever is unused is removed from the balance. Credits purchased before December 7, 2026 don't expire. Expiration dates may vary in certain countries, and the Consumer Credit Terms give more information.